A board-game companion app explains rules with the Claude API. Its eval shows a grading model two explanations under the headings "Human-written reference" and "Candidate". The staff version usually wins, and among generated versions the wordiest scores best, although players want quick answers mid-game.

Two biases of an LLM judge, a model used as a grader, match these symptoms, and both are handled in the judge's prompt.

Verbosity bias comes first. Judges reliably prefer longer answers unless told otherwise, so add an instruction not to reward length for its own sake.

Label deference is the second. Do not tell the judge which response is the "reference", "baseline" or "human" one. Replace the headings with neutral ones such as A and B, and keep the record of which explanation is which in the eval code, outside the prompt.